# Code review: the outbound sign-in request for connector sign-up

**Change under review:** our connector's authorization server adds signing in with Claude (beta). Two requests are nested here. Claude's request reaches our server and asks for access to a person's account. Inside it, our own sign-in request goes to `auth.claude.com` to learn who the person is.

**1. `state` is copied from Claude's request.** Nothing from Claude's request may be reused in ours. We already saved that request under a random value, so send that value as `state`, and keep our `nonce` and code verifier under it. The redirect URI should be the one pointing to our authorization server.

**2. `scope` contains `offline_access`.** Remove it. A new sign-in that includes it can end the refresh token our product holds for this person. If we need a refresh token, we ask for it when the person signs in from the product.

**3. The configuration confuses two client IDs.** When someone clicks **Continue with Claude**, the browser arrives at a URL like this:

```text
https://auth.example.com/authorize?response_type=code&client_id=CLAUDE_CLIENT_ID&...&idp_hint=claude
```

That `client_id` is the one our server uses for Claude. The patch compares it with our OAuth app's client ID, which is a different thing.

**4. The callback looks up accounts by email first.** The order should be: locate Claude's request through our `state`, check the callback's `iss`, exchange the code, and validate the ID token. Then search by `sub`, the person's identifier for our app, and only afterward by email address. An email match can require a login first.

**5. Accounts are created silently.** A person with no account must be presented with our privacy policy and our own terms before we create one.